**I set `CLAUDE_CODE_OTEL_CONTENT_MAX_LENGTH` high, yet content in my Claude Code telemetry is truncated well short of it. Why?**

Check whether `OTEL_ATTRIBUTE_VALUE_LENGTH_LIMIT` is set. It is the standard OpenTelemetry SDK limit on the length of an attribute value, and Claude Code v2.1.214 or later caps content-bearing telemetry attributes at whichever is smaller: that limit or `CLAUDE_CODE_OTEL_CONTENT_MAX_LENGTH`. Taking the smaller number keeps the truncation marker inside the SDK limit.

Look at two variants as well, `OTEL_LOGRECORD_ATTRIBUTE_VALUE_LENGTH_LIMIT` and `OTEL_SPAN_ATTRIBUTE_VALUE_LENGTH_LIMIT`. Claude Code reads them the same way, and the smallest value you've set applies to all signals. A low span limit therefore shortens log content too.

```bash
echo $OTEL_ATTRIBUTE_VALUE_LENGTH_LIMIT
echo $OTEL_LOGRECORD_ATTRIBUTE_VALUE_LENGTH_LIMIT
echo $OTEL_SPAN_ATTRIBUTE_VALUE_LENGTH_LIMIT
```